**Briefing: mid-conversation tool changes in the Claude API**

On July 24, 2026, Anthropic's Claude changelog announced a new beta under the headline "Add or remove tools mid-conversation and keep your cache." The entry was listed for API accounts and filed under the Engineering department. It concerns developers who give Claude tools, meaning the capabilities that a request makes available for the model to call, and who rely on the prompt cache, which lets repeated prompt content be reused across requests at a saving.

The announcement describes a beta that lets a developer change a conversation's tool list from one turn to the next without losing the prompt cache. Both directions are covered: tools can be added, and tools can be removed. Anthropic summarizes the change in one sentence: "A conversation's tool list no longer has to stay fixed."

The benefit that Anthropic claims is aimed at agents. Since the cache stays intact when the list changes, an agent can pick up a tool at the point when a task needs it and still keep the savings that caching provides.

At the time of the announcement, four models were named as having the feature in beta:

- Claude Fable 5
- Claude Mythos 5
- Claude Opus 5
- Claude Opus 4.8

That list reflects the July 24, 2026 entry, which labeled the feature a beta on each of the four.